**Same code, two platforms: a long `summary` string in my JSON trickles in on the Claude API but shows up in one lump on Amazon Bedrock. Did I misconfigure something?**

That difference is expected. When you stream JSON outputs (`output_config.format`), a long string value usually starts arriving word by word after its first 200 bytes. Amazon Bedrock and Claude Models on Google Cloud (Google managed) are the exceptions, where any long string can be delivered all at once.

On any platform, a string whose schema uses `enum`, `const`, `format`, or `pattern` can also come in a single piece. Write the display code so it copes with both gradual and all-at-once delivery.